Every Friday, Omar, a product manager, copies passages from files on his laptop into a chat box, reads the replies, and then assembles the status report himself. He would like to hand over the whole job instead of asking for advice piece by piece.

Claude Cowork is Anthropic's product for that kind of handoff. It connects to a user's desktop and files for end-to-end task completion, and Anthropic's guide "Deploying Claude across your organization" sums it up as "Delegate to Claude." The guide dates Claude Cowork to 2026 and names product managers among the people it is for. The connection to desktop and files bears on Omar's problem because his material already lives there. The guide contrasts this way of working with chatbot use, where a person asks a question, gets an answer and then does the work personally.